**Clicking is perception, not proof**

Finding the correct button on a screen and landing a click on it is mostly a perceptual, mechanical job. A coding or math problem is a different kind of task, and that gap is why giving a model more room to reason does not always pay off in UI automation. Anthropic makes this argument for Claude Opus 4.7 and the Claude 4.6 family (Opus 4.6, Sonnet 4.6 and Haiku 4.5) in its May 13, 2026 article, "Best practices for computer and browser use with Claude."